The cold-start-interview skill in the ai-governance-legal plugin of Anthropic's claude-for-legal repository names two priorities for a user who has no seed documents (existing policies, assessments, agreements or tool lists) to share. One is use case red lines, the proposals that are an automatic no, needed so the triage skill works correctly. The other is vendor positions, needed so the next agreement that comes in can be reviewed. Claude offers to build both from scratch "in the next 20 minutes" if the user wants.